**Replit in the Claude Marketplace**

The Claude marketplace carries a plugin for Replit under the tagline "Turn ideas into apps and websites instantly." At the center of the plugin is Replit's MCP server, the component through which a person working in Claude reaches Replit. According to the listing, the server lets users create, update, and manage full-stack web and mobile applications directly from Claude, and the instructions are given in natural language.

Replit Agent powers the server. The listing says the server transforms prompts into apps that are live and deployed, complete with databases, authentication, and custom domains. On that account, a description typed into Claude ends as a deployed application with those three elements included.

Two technical properties define how the connection to the server works. For authentication, the server supports OAuth 2.0. For transport, meaning the way messages travel to and from the server, it supports Streamable HTTP. The server also integrates with Replit's cloud development platform.

The word "authentication" appears in two senses in Replit's description, and they should be kept apart. The first is authentication as a feature of the apps that Replit Agent builds, named alongside databases and custom domains. The second is OAuth 2.0 authentication, which is a property of the MCP server itself.